**Q: What type describes the thing a hook returns in the TypeScript Agent SDK? I keep finding `...HookInput` types but nothing for the output.**

Look for `HookJSONOutput`. It is the hook return value in `@anthropic-ai/claude-agent-sdk`, and it is a union of two shapes, `AsyncHookJSONOutput` and `SyncHookJSONOutput`. The async shape requires `async: true` and allows an optional numeric `asyncTimeout`. The sync shape has optional fields such as `continue`, `decision` (`"approve"` or `"block"`), `reason`, `systemMessage` and `hookSpecificOutput`. A value that matches either member is a valid `HookJSONOutput`.

```typescript
type HookJSONOutput = AsyncHookJSONOutput | SyncHookJSONOutput;

const a: HookJSONOutput = { async: true };
const b: HookJSONOutput = { decision: "block", reason: "Not in scope" };
```